The advisor tool, a beta feature of Claude Platform, pairs an executor model with an advisor model that gives it advice. The advisor has to be at least as capable as the executor. For a Claude Fable 5.2 or Claude Mythos 5.2 executor, that leaves two valid values for `model` in the advisor tool definition: `claude-fable-5-2` and `claude-mythos-5-2`. Naming any other advisor returns a 400 `invalid_request_error`, even Claude Fable 5.1 or Claude Mythos 5.1. Update the advisor's `model` in the same change that moves the executor.